Players in an escape-room app puzzle over a clue for ten minutes before asking for a hint. The developer wrote a timer that pokes the model during those silences, starts counting when the last reply finishes, and ignores pokes that hang. Some hints still bill as though the whole story script were new.

The technique is a keep-alive request for the 5-minute prompt cache on the Claude API. Anthropic's tests resent the unchanged prefix (here, the story script) with `max_tokens: 0` every 4 minutes, timed from the start of the previous request. The timer should therefore count from when a request starts, not from when its reply ends.

Hung requests matter too. In the Claude Fable 5.2 test, every time the client stopped waiting for a keep-alive request, the cache expired and the next keep-alive request had to write the prefix again.